An engineer debugging a failed read of a local session (one that ran on a user's machine) might suspect expired retention, yet the Claude Compliance API response looks identical for three other explanations. Zero data retention may apply to the session, the session may never have existed, or the ID may fall outside the organizations the key can read, another parent organization included. Retention expiry here means that all activity has aged past the period of the organization that ran the session. Each case returns 404 with `Local session not found.`